**Upgrading our Claude Code GitHub Action from beta, I turned `max_turns` into `--max-turns` without trouble. So `custom_instructions` should be `--custom-instructions`, shouldn't it?**

That pattern breaks here. The beta `custom_instructions` input has no CLI flag of the same name. In v1 it becomes `--append-system-prompt`, which you pass inside `claude_args` with your other CLI arguments:

```yaml
- uses: anthropics/claude-code-action@v1
  with:
    claude_args: '--max-turns 5 --append-system-prompt "Follow the style of the existing code"'
```

Move the text of your old instructions to that argument and delete the `custom_instructions` key. The migration guide in the `anthropics/claude-code-action` repository lists the full mapping from beta inputs to v1.